**Q: It looks like some TRES Finance reports use the same value for their format code and their category. Is that real?**

It is. In the catalog of the `tres-report-create` skill (TRES Finance plugin for Claude Code), four reports have an `exportFormat` identical to their `entitiesType`, the category: Historical Balance Format uses `HISTORICAL_BALANCE`, Staking Rewards & Positions uses `STAKING_DATA`, Audit Trail / Log uses `AUDIT_LOG`, and Login History uses `LOGIN_HISTORY`.

Cost Basis Inventory does not follow that pattern. Its `exportFormat` is `COST_BASIS_INVENTORY`, its `entitiesType` is `BALANCE`, and it needs special handling with extra parameters: it is triggered through `transaction` and requires exactly one asset-class id in `children_Asset_AssetClass_In`.